Whether Google or Anthropic manages the offering, Claude Models on Google Cloud name the legacy Claude Opus 5 model with the same string. Microsoft Foundry, Claude Platform on AWS and the Claude API share that string too, so one configuration value can name the model across all five platforms. Only the two Amazon Bedrock options depart from it, by adding an `anthropic.` or `global.anthropic.` prefix. The shared identifier on the five platforms is `claude-opus-5`.